`client.beta.sessions.threads` works with the threads of a beta Managed Agents session in the Anthropic TypeScript SDK. Its `list` method takes `sessionID` and calls `GET /v1/sessions/{session_id}/threads`. Its `retrieve` method takes `threadID` and calls `GET /v1/sessions/{session_id}/threads/{thread_id}`, and `archive` takes `threadID` and calls `POST /v1/sessions/{session_id}/threads/{thread_id}/archive`. The namespace includes no create, update or delete method.

```
client.beta.sessions.threads.list(sessionID, { ...params }) -> BetaManagedAgentsSessionThreadsPageCursor
client.beta.sessions.threads.retrieve(threadID, { ...params }) -> BetaManagedAgentsSessionThread
client.beta.sessions.threads.archive(threadID, { ...params }) -> BetaManagedAgentsSessionThread
```